**A Java client that is asynchronous from the start**

An application that makes its Claude API calls asynchronously can skip calling `async()` on the synchronous client. The Anthropic Java SDK offers a client whose methods mostly return `CompletableFuture`s directly, with the same options as the synchronous one. Create it with `com.anthropic.client.okhttp.AnthropicOkHttpClientAsync` and hold it as a `com.anthropic.client.AnthropicClientAsync`.

```java
AnthropicClientAsync client = AnthropicOkHttpClientAsync.fromEnv();

MessageCreateParams params = MessageCreateParams.builder()
    .maxTokens(1024L)
    .addUserMessage("Hello, Claude")
    .model(Model.CLAUDE_OPUS_5_6)
    .build();

CompletableFuture<Message> message = client.messages().create(params);
```